# How to upgrade the Anthropic SDK when OpenTelemetry is already in your application

Your application already uses the OpenTelemetry SDK, and you want the Anthropic SDK to add spans (records of single operations) for its Claude calls. The install step then has one part: get the latest Anthropic SDK. Installing the OpenTelemetry SDK with a console exporter, which prints spans, is an extra step for applications that lack it, so you can skip it.

**Four languages need a single plain command.**

- Python: `pip install --upgrade anthropic`
- TypeScript: `npm install @anthropic-ai/sdk@latest`
- C#: `dotnet add package Anthropic`
- Go: `go get github.com/anthropics/anthropic-sdk-go/v2@latest`

**Four languages have a detail to watch.**

- PHP installs Guzzle 7 in the same command: `composer require "anthropic-ai/sdk" "guzzlehttp/guzzle:^7"`.
- Ruby depends on your `Gemfile`. Run `bundle update anthropic` if the gem is listed there, and `bundle add anthropic` if it is not.
- Rust adds the crate with a Cargo feature: `cargo add anthropic --features opentelemetry-0_33`. The version of your OpenTelemetry crates has to match the one in that name, 0.33.
- Java is changed in the build file. Add the dependency, or raise an existing one to at least 3.27.0. Maven uses groupId `com.anthropic`, artifactId `anthropic-java` and version `3.27.0`. Gradle uses this line:

```kotlin
implementation("com.anthropic:anthropic-java:3.27.0")
```

Next, make sure that your application registers a tracer provider, the OpenTelemetry object that creates spans and passes them to your exporter, before the first Anthropic SDK call that you want traced.